**Testing a mod you just wrote for Claude Code**

Trying out a mod that sits in a local directory takes two steps in two places. The mod's slash command, such as `/hello-tabs`, is run at the Claude Code prompt. Before that, Claude Code has to be started from the shell with the directory of the mod (a plugin with hook code), and the flag for this is `--plugin-dir`:

```bash
claude --plugin-dir ./hello-tabs
```